`option.WithRequestTimeout()` differs from a context timeout in one respect that matters for large non-streaming Messages requests in the Anthropic Go SDK: it prevents the error `streaming is required for operations that may take longer than 10 minutes`, which a context timeout does not do. Any non-zero value works when passed directly to the client or the request. Pick one long enough for the response to finish. An idle connection can still drop, and the default HTTP client still waits no more than 10 minutes for response headers.

```go
client := anthropic.NewClient(
	option.WithRequestTimeout(9*time.Minute),
)
```